**Finance asked which of our refusal recovery calls are discounted and which aren't. Is there a clean breakdown?**

For fallback credit on Claude Platform (beta, header `fallback-credit-2026-07-01`), the discount follows the credit token that comes with a refusal. The three recovery retries, tried in order after 400 errors, break down like this:

1. Continue the partial response: sends the token.
2. Resend the original request: sends the token.
3. Resend the original request with no token: gives up the credit and goes through at the normal price.

When retry 1 or 2 redeems the token, it is billed at cache read prices. Those prices differ by model, so no single rate covers every case. Retry 3 is left out entirely when server tools have run, because it would run them again.